**Q: So the comparison in the rebalance review shows how the new allocation is going to perform once we switch, correct?**

Not correct. Forecasts are out of scope for the portfolio-rebalance-review skill in Anthropic's Claude for Financial Advisors plugin. Its performance comparison, which sets a client's current allocation against a proposed one, looks backward: it says how the proposed allocation would have behaved over a period that has already happened. The skill instructs Claude never to say how that allocation will behave. The same caution shows up in the wealth projection it can offer, where percentile bands simulated from forward assumptions are labeled as a hypothetical range and never as a forecast or a plan result.